**Matching a need to a Managed Agents building block**

Which part of Claude Managed Agents (beta) to work with depends on what has to change. To define a model, system prompt, and tools once and use them again under a version, create an agent configuration. To adjust what the network allows or how the sandbox is set up, configure an environment. To react to what the agent reports, or to redirect it before it finishes, use the session event stream.